An identity engineer named Kofi compares his agency's staff list with the accounts in Claude for Government. His script makes one request for all users, and it now reports exactly 1,000 people out of 2,400. The column for group names is empty as well.

Both symptoms come from release 2026.11.12.1 of Claude for Government, which changed directory sync (SCIM). A breaking change limited the `/Users` and `/Groups` lists to at most 1,000 records per request, even when no `count` is sent. Kofi's script can no longer treat one response as the full list and has to make several requests.

The release also left `groups` out of `/Users` responses, which explains the empty column. Group membership and group mappings were unaffected, so nobody was dropped from a group by this change.